# When the Claude Agent SDK finds Claude Code but cannot launch it

One class of startup failure in the Claude Agent SDK occurs when the SDK resolves a path to the Claude Code CLI, finds a file there, and is unable to start it. The two SDK languages report this differently.

The Python SDK raises a `CLIConnectionError` whose message reads `Failed to start Claude Code: <detail>`. The detail is the operating system's own error. The TypeScript SDK has no error class for this case. It rejects the message iteration with an error that carries no SDK class, so the message text is what identifies the failure.

TypeScript uses three messages:

| Message | Meaning |
| - | - |
| `Claude Code executable at <path> exists but failed to launch` | The script at the configured path can't run, or the directory set in the `cwd` option doesn't exist |
| `Claude Code native binary at <path> exists but failed to launch` | The binary can't run, or the `cwd` directory doesn't exist |
| `Failed to spawn Claude Code process: <detail>` | Any other launch failure |

The native-binary message has a libc suggestion appended to it. That suggestion describes one possible cause and is not a diagnosis. A missing `cwd` directory produces the same message.

In both languages, the usual cause is a resolved path that leads to something that can't run. A text file, a directory, and a file without execute permission are typical examples. The remedy is to confirm that the configured path points at the `claude` executable itself and that the file has execute permission. TypeScript developers have one more check, which is that the directory named in `cwd` exists.